A review job that runs on a schedule with nobody watching needs a permission mode suited to unattended use and ceilings on what each run can consume. In the Claude Agent SDK, spend per run can be capped with `max_budget_usd` and turns with `max_turns`, while `permission_mode="dontAsk"` is used together with tools approved in advance. The Claude Cookbooks recipe that puts these settings together is "Build a Scheduled Repository Reviewer."